**Choosing a model for an application that edits its history**

Anyone who picks Claude Sonnet 5.6, Claude Opus 5.6, Claude Mythos 5.2 or Claude Fable 5.2 should expect resent `thinking` blocks to be validated against the conversation before them, whatever account sends the request. Claude Mythos 5.1 is validated for all accounts too, on three platforms: Foundry, Vertex and the Claude API. Claude Opus 5.5 and Claude Fable 5.1 are also concerned, though enforcement there is not universal: the 400 is certain with `prefix_mismatch_behavior: "error"` and possible with the setting unset. This validation is the history-editing check, also named preserved thinking.